**No rehearsal before attaching the key**

A release checklist for a construction-bid drafting tool includes the line "test the key first," and the developer working in Claude Platform on AWS can't find a button for it.

None exists there. For customer-managed encryption keys (CMEK), Claude Platform on AWS has no **Verify** step, so a problem with the key shows up when it is attached to a workspace. He can replace the checklist line with conditions to confirm beforehand:

- The key is enabled.
- The key is single-Region.
- The key is in the same AWS account and the same region as the workspace.
- The principal he is signed in as holds `kms:DescribeKey`, `kms:Encrypt`, and `kms:Decrypt` on the key.

If any of these is unmet, attaching fails. The key policy can also cause a failure and should match the policy on the setup page.